**Q: Fetching reference data for the anthropics/healthcare fraud-detection skill fails with "Could not resolve host" for cms.gov. Fix?**

According to the skill, that error for cms.gov or oig.hhs.gov means the command sandbox is blocking the request. The fetch, done by `scripts/fetch-reference.js` and `scripts/fetch-enrichment.js`, needs real network egress, so re-run it with the sandbox disabled.

Check the tool requirements as well. Both `unzip` and `pdftotext` must be on PATH. `pdftotext` comes from poppler; the skill notes that both tools ship with most distros, and poppler can also be installed with:

```bash
brew install poppler
```